**Where do I hook Claude Cowork up to the tools my sales team uses, and who decides what it can get into?**

Open Cowork and go to Customize → Connectors. Connectors are what let Claude Cowork work directly with your systems, and Cowork is more powerful when it has that direct link. As for who decides, you do: permissions and access are under your control. In a sales pipeline review, connecting your tools is one part of setup, alongside adding the optional Sales plugin and choosing a working folder on your machine for files such as this week's pipeline export.